**Handover notes: what the second request of a Claude tool loop carries**

Our agent runs on the Claude API with tools and thinking, the feature in which Claude reasons before it responds. It reasons between tool calls, and an agent of this kind can also keep its reasoning from one turn to the next. The request to study first is the one that returns a tool result. Its `messages` look like this:

```json
[
  { "role": "user", "content": "What's the weather in Paris?" },
  {
    "role": "assistant",
    "content": [
      { "type": "thinking", "thinking": "", "signature": "EqMBCkYICxIM..." },
      {
        "type": "tool_use",
        "id": "toolu_01CswdEQBMshySk6Y9DFKrfq",
        "name": "get_weather",
        "input": { "location": "Paris" }
      }
    ]
  },
  {
    "role": "user",
    "content": [
      {
        "type": "tool_result",
        "tool_use_id": "toolu_01CswdEQBMshySk6Y9DFKrfq",
        "content": "20°C, sunny"
      }
    ]
  }
]
```

The last user message does not start a new turn. It holds a tool result, so it continues the assistant turn that began with the question. Three consequences follow.

1. **Billing.** The reasoning behind the `get_weather` call is still in the context for this request and is charged as input. That is the case on every model, and it repeats for each further request of the turn.
2. **Caching.** Prompt caching stores a thinking block with the tool results that follow it, here the `20°C, sunny` result. Changing the `thinking` setting in the middle of the turn makes cached messages miss, so finish the turn before changing it.
3. **Limits.** The `max_tokens` value on this request limits this request only. A task budget works at the other scope, giving Claude a target for the full turn.

The rules for sending thinking blocks back in other turns are separate from these, which cover the turn in progress.